A new key type shows up in the Compliance API's `log_keys` array once the ML-DSA-65 key begins signing checkpoints of the beta Access Transparency log, which happens on February 5, 2027. A home-built verifier that parses every `verifier_key` string without filtering would then meet a key it may not support. Ahead of that date, have it drop unsupported keys from the `GET /v1/compliance/transparency_log/keys` response before any parsing. The field to filter on is `algorithm`.